# Help desk Q&A: what users notice after October 2026 Claude Desktop updates

These answers are for support staff in organizations that manage Claude Desktop with configuration keys.

**"Cowork is turned off. Why do my tasks still show?"**
That is the behavior introduced in v2.37337.1 (2026-10-13). With `coworkTabEnabled` set to `false`, Cowork tasks stayed listed in the sidebar and opened read-only. Before that release they disappeared.

**"Where do the model picker's names come from when the catalog is off?"**
From the app itself. In v2.37337.1, `modelCatalogEnabled` set to `false` took picker names, descriptions and effort options from the catalog bundled with Claude Desktop.

**"After the move to our new organization, plugins came back without a prompt. Is that a fault?"**
Not when `claudeAiImport.automatic3pImport` is in use. From v2.42304.0 (2026-10-15), it also reinstalled, without asking, the optional plugins that the person had switched on. The plugin had to come from an optional `allowedPluginMarketplaces` entry, and that entry needed the same source in both the old and the new organization.

**"End-user attribution is on although our configuration turns it off. What happened?"**
Check the capitalization of the key. v2.37337.1 treated `enduserAttribution` as unrecognized, so its setting no longer applied and no deprecation notice appeared. Attribution was on until `endUserAttribution` was set.

**"Then why did devices configured through the Windows registry keep the setting?"**
Registry names ignore case, so there the former name still read as `endUserAttribution`. The rename is needed wherever the configuration is delivered some other way.